# Identifying the Zoom Video SDK Build for iOS

The Zoom plugin is a partner-built Claude plugin for planning, building and debugging Zoom integrations, kept in the anthropics/knowledge-work-plugins repository on GitHub. Its video-sdk skill includes a short iOS reference file, `versioning-and-compatibility.md`, which states which SDK build the reference describes and what a developer should watch when versions change.

Two pieces of package evidence identify the build. The archive of the Zoom Video SDK for iOS is named `zoom-video-sdk-iOS-2.5.0.zip`, and the version file inside it reads `v2.5.0(33006)`. Both carry the version 2.5.0, while the internal file adds the number 33006 in parentheses.

The package does not contain its own release history. According to the reference, the changelog is not bundled with the SDK, and release details are hosted externally on the developer support portal. The reference lists this among the points of drift to watch. A developer who unpacks the archive can confirm the version from the files at hand but has to go to the portal to learn what changed in that release.

Version identity also matters outside the app. Among its compatibility notes, the reference advises keeping the iOS SDK and the backend token claims aligned to the same release train, meaning the same line of releases. Token claims are the fields that a backend places in the tokens it issues, so the advice treats the client SDK and the server that issues tokens as two parts that should move together.